# Code review: a Python script that shuts Claude out of a Slack workspace's channels

The script below calls the Claude Tag API (beta, Claude Enterprise plan) over HTTP with Python's `requests` library. Its author wants Claude kept out of every channel that is set up in one workspace.

```python
import os, requests

URL = "https://api.anthropic.com/v1/organizations/claude_tag/slack_channels"
HEADERS = {
    "x-api-key": os.environ["ANTHROPIC_API_KEY"],
    "anthropic-version": "2026-10-21",
    "anthropic-beta": "experimental-claude-tag-2026-10-21",
}

body = requests.get(URL, headers=HEADERS,
                    params={"slack_workspace_id": "T01ABCD2EFG"}).json()
for channel in body["data"]:
    requests.delete(f"{URL}/{channel['id']}", headers=HEADERS)
```

**Keep:** sending `slack_workspace_id` without `slack_channel_id` is the right way to list all channels set up in the workspace.

**Fix, pagination:** one call returns 20 items by default, so the rest of a larger workspace is skipped. Feed `next_page` back as `page` until it is `null`.

**Fix, wrong action:** `DELETE` doesn't keep Claude out. A removed channel reverts to the workspace's settings, which can enable Claude again. It is also destructive: settings, bundle attachments, sessions, transcripts, memory, routines and artifacts in Claude Tag are deleted with no way back, although the channel in Slack is untouched. Setting `enabled` to `false` is what the author needs.

```python
params = {"slack_workspace_id": "T01ABCD2EFG"}
channels = []
while True:
    body = requests.get(URL, headers=HEADERS, params=params).json()
    channels += body["data"]
    if body["next_page"] is None:
        break
    params["page"] = body["next_page"]

for channel in channels:
    requests.post(f"{URL}/{channel['id']}", headers=HEADERS,
                  json={"settings": {"enabled": False}})
```

**Note:** channels shared across Enterprise Grid workspaces need other controls to keep Claude out, so handle them separately.